At seven in the morning, Tunde, the on-call engineer at a news publisher, finds that the overnight audience report never arrived. One job in Prefect Cloud failed, a second started late, and a third seems to be hanging. He wants help working out what went wrong.

The Prefect plugin for Claude is meant for this kind of diagnosis. Its Claude marketplace listing says it can be used to diagnose failed, late, or stuck runs, to review workspace and worker health, and to search current Prefect documentation and release notes. With Prefect Cloud connected, Tunde can ask Claude about the three runs, then about the health of his workspace and workers, then about what the documentation says. The plugin's tools include `get_flow_runs`, `get_flow_run_logs`, `get_task_runs` and `get_work_pools`.

All of the hosted tools are read-only, so the plugin supports the investigation, while Tunde applies any fix himself.